A webhook handler that receives a `deployment_run.*` event from Claude Managed Agents (beta) can look up the run record that the event concerns. The event holds the run's ID in `data.deployment_run_id`. That value fills the path of the retrieval endpoint:

```
GET /v1/deployment_runs/{deployment_run_id}
```

With the Python SDK, the handler passes the same ID to `client.beta.deployment_runs.retrieve(run_id)` and gets back that one deployment run, the record of a single trigger attempt.